**Q: Regex newbie here. Which special symbols should I know before I write patterns for hookify rules?**

The writing-hookify-rules skill, part of the hookify plugin in anthropics/claude-plugins-official, lists eight common metacharacters, which are symbols that stand for something other than themselves.

Four of them describe a kind of character. `\s` is whitespace (space, tab or newline), `\d` is a digit from 0-9, `\w` is a word character (a-z, A-Z, 0-9 or _), and `.` is any character.

Three control repetition. `+` means one or more, `*` means zero or more, and `?` means zero or one.

The last, `|`, means OR. The pattern `rm\s+-rf` combines two of these: `\s+` asks for one or more whitespace characters between `rm` and `-rf`.